**Q: Which MCP features did SEP-2577 deprecate?**

Three core features of the Model Context Protocol (MCP): Roots, Sampling and Logging. SEP-2577 was created on 2026-04-14 and has Final status.

- Roots gives a server informational guidance about which directories or files it should operate on.
- Sampling allows a server to request LLM completions from the client.
- Logging allows a server to send structured log messages to clients through the protocol.

Deprecation under SEP-2577 is not immediate removal. Wire-level behavior stays unchanged during the deprecation period, and the notice tells implementers to stop building on the three features and plan for their eventual removal. Because SEP-2577 is a historical record, check the current MCP specification and its changelog for present requirements.